**Before and after: a Python MCP connector call gains a second turn**

The MCP connector is a Messages API beta. Anthropic connects to a remote MCP server on the server side, and Claude calls the tools hosted there directly. The flag `mcp-client-2025-11-20` enables it on `client.beta.messages.create(...)`.

*Before: a single request.*

```python
response = client.beta.messages.create(
    model="claude-opus-5-6", max_tokens=1024,
    betas=["mcp-client-2025-11-20"],
    mcp_servers=[{"type": "url", "url": "https://example/sse", "name": "example-mcp"}],
    tools=[{"type": "mcp_toolset", "mcp_server_name": "example-mcp"}],
    messages=messages,
)
first = response.content[0]
```

A follow-up turn introduces a hazard. Claude Opus 5.6, like Claude Sonnet 5.6, Claude Fable 5.2 and Claude Mythos 5.2, counts a change to the server's tools as a history edit and can return a 400 on the next request.

*After: the tool list is pinned.*

```python
response = client.beta.messages.create(
    model="claude-opus-5-6", max_tokens=1024,
    betas=["mcp-client-2026-09-15"],
    mcp_servers=[{"type": "url", "url": "https://example/sse", "name": "example-mcp"}],
    tools=[{"type": "mcp_toolset", "mcp_server_name": "example-mcp"}],
    messages=messages,
)
messages.append({"role": "assistant", "content": response.content})
first = next(b for b in response.content if b.type != "mcp_tool_listing")
```

Three things changed. The `betas` list now holds `mcp-client-2026-09-15`, which every request must send. The assistant message is appended whole, because it has to go back unchanged with its `mcp_tool_listing` blocks intact. The read of `content[0]` became a search that passes over those blocks.

The revised version suits the Claude API and Claude Models on Google Cloud (Anthropic managed), the platforms with that beta. On other platforms the alternative is `thinking.block_binding.prefix_mismatch_behavior: "drop_block"`, which drops the affected thinking blocks and needs beta `thinking-binding-controls-2026-08-01`, where the platform offers it.